Nadia, a nursing student, asks in a single message for a summary of a medical paper, a critique of that summary and a polished rewrite. The results vary from run to run, and one includes a figure the paper never gave. Anthropic's guide "Best practices for prompt engineering for 2026" has a remedy for each problem.

If a task is too complex and results are unreliable, the guide advises prompt chaining: breaking it into multiple prompts, each doing one thing well, with each output feeding the next. Its example runs in three steps: summarize the paper, review the summary for accuracy, clarity and completeness, then improve it from that feedback. The trade-off is added latency.

If the AI makes up information, the guide advises explicitly giving permission to say "I don't know" when uncertain. Nadia can add that permission to her summary prompt.